**Q: I turned on prompt caching and asked Claude for a long essay as a speed test. I assumed it would write faster with the cache, but I can't see much difference. Why?**

Caching doesn't speed up the writing. Prompt caching in the Claude API affects only input processing time, the time spent on the prompt you send. Generating the response is a separate cost in time that caching leaves alone, so a long essay adds time that has nothing to do with the cache. For a cleaner test, ask for a short output. The Claude Cookbook tutorial from August 14, 2024, using `claude-sonnet-4-5`, sends an entire novel and asks, "What is the title of this book? Only output the title." The answer was 8 output tokens, which kept generation time low.